**Three ways a compaction pause can end**

In the Claude Messages API's threshold compaction (beta, header `compact-2026-01-12`), `pause_after_compaction` is `false` unless you set it. Setting it to `true` makes the API stop after the summary step, so that you can add content blocks, such as preserved recent messages or instructions, before the response resumes. The paused message carries a `compaction` block, and there are three cases.

| Case | Stop reason | Block `content` in Python | Next step |
| --- | --- | --- | --- |
| Summary written | `compaction` | The summary text | Append the response and continue |
| No summary written | `compaction` | `None` | Keep the original messages |
| Safeguards blocked the summary | `refusal` | `None` | Keep the original messages; read `stop_details` |

In the third case, `stop_details` supplies the policy category if one exists. This Python code continues after any of the three:

```python
client = anthropic.Anthropic()
messages = [{"role": "user", "content": "Help me refactor this test suite"}]

response = client.beta.messages.create(
    betas=["compact-2026-01-12"],
    model="claude-opus-5-6",
    max_tokens=16000,
    messages=messages,
    context_management={
        "edits": [{"type": "compact_20260112", "pause_after_compaction": True}]
    },
)

block = next((b for b in response.content if b.type == "compaction"), None)
if block is not None:
    if block.content is not None:
        messages.append({"role": "assistant", "content": response.content})
    response = client.beta.messages.create(
        betas=["compact-2026-01-12"],
        model="claude-opus-5-6",
        max_tokens=16000,
        messages=messages,
        context_management={"edits": [{"type": "compact_20260112"}]},
    )
```

Resuming is an ordinary second call that repeats the beta name and the edit. Had the condition been `response.stop_reason == "compaction"`, the refusal row would have gone undetected. The inner check leaves `messages` unchanged when there is no summary to continue from.